**Does a permission policy enforce itself on my custom tool?**

*I set a permission policy on a custom tool in Managed Agents. Will the sandbox block calls to it for me?*

The sandbox isn't where that tool runs. In Claude Managed Agents (beta), custom tools run in your application, and your code is what limits them.

The tool's permission policy adds a limit under one condition: your code must act on the outcome of each call. If your application executes the tool regardless of that outcome, the policy does not constrain it. More broadly, the Managed Agents security settings do not secure your custom tools, so the checks belong in the application code that runs them.